The sales operations lead at a software company, Nadia, wants Claude to look up accounts in Salesforce. The integration her team prepared has no fixed token to paste. It comes with a private key that signs a token, which the service trades for access.

In a Claude Tag custom connector, the matching credential type is **OAuth 2.0 JWT bearer**. It is for APIs that exchange a JWT signed with your private key for an access token, such as Salesforce or DocuSign.

Nadia selects that type under **Credential type** and pastes the key into the **Private key (PEM)** field. The field takes a PEM-encoded RSA private key without a passphrase, in the format that begins with one of these lines:

```
---BEGIN PRIVATE KEY---
---BEGIN RSA PRIVATE KEY---
```

The form doesn't check the key's format, so a key in the wrong format fails only when she saves.